**Does F6 cycle through areas in Claude Docs the way it does in Claude Slides?**

*I'm used to F6 and Shift+F6 in my decks, but Shift+F6 gets me nowhere in a doc.*

It works differently in Claude Docs, and F6 doesn't work with Shift there. With text selected, F6 moves from the text to the formatting toolbar. With the cursor in a table or a code block, it moves to that table's or code block's "More actions" button. Cmd+F6 (Ctrl+F6 on Windows) does the same job as F6. To get back to the text, press Escape or Tab. The next-area and previous-area behavior you know belongs to the Claude Slides and Claude Design editors.